# Denying every tool in Claude Code with one pattern

Blocking all tools in Claude Code takes a single wildcard, `"*"`, placed where the tool name goes in a deny rule. The same approach does not work for granting access, because allow rules reject globs other than MCP (Model Context Protocol) ones. A deny rule naming a tool that Claude Code doesn't know triggers a warning at startup. These behaviors came on June 6, 2026 with version 2.1.166, which introduced glob pattern support for deny rules.